After IT replaces the gateway token over the weekend, a project coordinator's Claude for Outlook returns 401 errors on Monday. His company runs the Claude for M365 add-ins through a third-party platform, and he asks whether signing out is worth trying.

Here it can be. Logging out and signing in again helps when the IT team issued a new token, key or URL that a bootstrap endpoint can't apply for the user. It also helps with Google sign-in on a Vertex AI connection that uses `gcp_base_url`, when the gateway's policy allows the user and the error continues, because a new sign-in gets a new Google token.

Logging out deletes saved Outlook conversations. It doesn't fix a 401 while the connection details and sign-in stay the same, so the token and configuration checks still come first.